`portfolio.yaml`, stored in `~/.claude/plugins/config/claude-for-legal/ip-legal/`, holds the portfolio register for Anthropic's IP Counsel (ip-legal) plugin. It gets its first data during setup when the user provides a portfolio export or IP management system access. Without either, setup leaves only a placeholder pointer for the portfolio tracker to complete at a later time. The skill responsible for this seeding is `cold-start-interview`.